**So a person signs off on every single preservation outside our key, right? I remember hearing that it's always human-reviewed.**

There is one exception to "always": CSAM screening. For customers using customer-managed encryption keys (CMEK), preservation means that Anthropic keeps specific records under Anthropic-managed encryption instead of the customer's key, which it may do in three narrow cases. Outside of CSAM screening, that requires a human reviewer's explicit decision, and it follows Anthropic's retention policy for commercial data. CSAM screening sits outside that requirement. What does hold for every instance of preservation is the reporting: each one generates a Compliance API Activity Feed event with a reason code conveying its purpose.